A security analyst at a hotel chain drafts two items for the monitoring backlog of the chain's Claude organization. One is an alert whenever someone switches the Security posture page off. The other is a chart grouping sign-off changes by how each control is checked.

The Compliance API's Activity Feed does not fully support either. It records changes to attestations, the values saved for security controls on that page, as `org_security_control_attestation_updated` activities. It does not record each time the page is turned off or on, so a detection rule should not be relied on to catch that. A silent rule would prove nothing.

The chart lacks its grouping column. Activities do not say whether an attestation's control is automatic, manual, or information-only. The `control` field is an opaque identifier and should not be parsed for hints. From the feed alone, she can group by `control`, `action`, or `status` instead.